An interactive fiction studio has Claude write chapters into a `publish_chapter` tool. To make the wait feel shorter, a developer added a fake typewriter animation that replays the text after the full chapter arrives. Readers still wait before the first word appears.

Fine-grained tool streaming on the Claude API makes the animation real. With `eager_input_streaming` set to `true` on `publish_chapter` and streaming enabled on the request, fragments of the tool input start arriving from the moment Claude begins the parameter. Joined in order, they form the full tool input, so the studio can display text progressively and also keep the assembled result.

The pieces also look different from those of standard buffered streaming, where the API holds and validates each parameter value first. They are typically longer, with fewer breaks in the middle of a word. The API does not validate them, so the final parse should be guarded.